# Troubleshooting 404 and 400 responses from List Plugin Shares

**Symptom:** a call to `GET /v1/organizations/plugins/{plugin_id}/shares` in the Claude API's Plugins API fails with a 404 or a 400. Before looking at causes, confirm that the path holds the Plugin's ID, the value prefixed `plugin_`, such as `plugin_01JyHfbRkZvD1gW7oTqXc3Ne`.

**404: the Plugin is organization-owned.** Shares exist only on member-owned Plugins. A Plugin owned by the organization is governed by installation settings, so this path has nothing to return for it.

**404: the key may not read the organization in `organization_id`.** Only one class of key can read a different organization: a `read:org_audit` or `read:compliance_org_data` key created for all of a parent organization's linked organizations. Every other key is limited to its own organization's ID, and naming another one produces a 404.

**404: the organization is outside the key's parent.** Even a key of that wider class reaches only children of its own parent organization.

**404: the named child organization lacks the Plugins API.** The API serves Claude Enterprise organizations alone. It is unavailable to Claude Platform (Claude Console) organizations and to organizations with HIPAA readiness enabled, so check whether the child falls into either group.

**400: `organization_id` is malformed.** The parameter takes the organization's UUID or its `org_`-prefixed ID. Any other value is rejected with a 400.

**Also check whether `organization_id` was omitted.** It is optional for most keys, but a key that has no organization of its own has to send it on every request.